Whether "Allow for all tasks" extended to scheduled Cowork tasks depended on managed configuration in Claude Desktop 6.28899.2, released 2026-11-19. The rule concerned tools of a plugin's remote MCP server run by Claude Code. Coverage required that `mcpPersistentAlwaysAllowEnabled` not be `false` and that a second key be unset, since any value of it, even 0, excluded scheduled tasks. Removing that key later does not widen an approval given while it was in place. The second key is `mcpScheduledTaskApprovalLifetimeDays`.